"Provide reasonably abstract tools" is the key best practice for building effective agents with Claude, according to Claude Academy's course on Claude with Google Cloud's Vertex AI. It means choosing tools that Claude can combine creatively instead of hyper-specialized tools that each solve one specific problem. Claude Code demonstrates the principle: it has generic tools such as `bash`, `read` and `edit`, and it has no dedicated "Refactor" or "Run Tests" tool.